A freelance interface designer draws mockups in Sketch for one client and in Figma for another. Both clients' product managers are adopting the same AI assistant, and she is curious how each mockup tool fits.

The assistant is the product-management plugin in Anthropic's knowledge-work-plugins repository. Its `~~design` placeholder refers to whatever design tool the user connects. Figma is the included choice: the plugin comes with a Figma MCP server, the connector that links the plugin to that tool. Sketch and Adobe XD are the other options listed for the category.

For the Figma client, the included server applies. The Sketch client would connect an MCP server for Sketch. The plugin allows this because its workflows are described by category, not by product, and any MCP server in the design category works.